**Q: Is there a dedicated Access Transparency endpoint? I can't find one.**

There isn't a separate endpoint. Access Transparency, the record of Anthropic employees viewing your covered content, delivers its events on the Compliance API Activity Feed as the `anthropic_access` activity type. Query `/v1/compliance/activities` and filter with the `activity_types[]` parameter:

```bash
curl --fail-with-body -sS -G \
  "https://api.anthropic.com/v1/compliance/activities" \
  --data-urlencode "activity_types[]=anthropic_access" \
  --data-urlencode "limit=50" \
  -H "x-api-key: $ANTHROPIC_COMPLIANCE_ACCESS_KEY" \
  -H "anthropic-version: 2026-10-21"
```

This curl command sends your Compliance Access Key in the `x-api-key` header and sets `limit` to 50. The Compliance API must be on for your organization, because the events can be read only while it is.